**Deciding whether the MRPeasy plugin for Claude fits a task**

MRPeasy is a manufacturing ERP (enterprise resource planning) system, and the Claude plugin marketplace carries a plugin of the same name. Four questions help settle whether that plugin suits a given piece of work.

**Does the task only read data?** The plugin's listing describes its access to a MRPeasy account as read-only, provided through MRPeasy's MCP (Model Context Protocol) server. Checking which items are low in stock is a reading task. Creating a purchase order or editing an invoice is a change to the account, and read-only access does not extend to it.

**Is the record type covered?** The stated coverage is invoices, shipments and reports; inventory, including low stock; customer orders, purchase orders and manufacturing orders; and BOMs (bills of materials) together with routings.

**Can the person asking see those records in MRPeasy?** Each user signs in with a MRPeasy account, and the listing states the limit directly: "you see only what your MRPeasy user rights allow." Records outside those rights stay out of view, even when the record type is one that the plugin covers.

**Is the goal a question, an analysis or a report?** One of the plugin's components, mrpeasy-data, is intended for any of the three when it draws on data from a connected MRPeasy account. Its description names customer, manufacturing and purchase orders, inventory, low stock, shortages, costs, shipments and traceability among its subjects.

A task that passes all four checks matches what the listing says the plugin offers.